**A connection that closes in the middle of a long pause**

An idle timeout of 30 seconds or less can make a client drop a healthy connection while Claude is still producing a schema-following response. The gap comes from the spacing of the events that the Claude API emits when a structured outputs stream goes quiet: as much as 30 seconds can separate them. These are `ping` events. Raising the timeout above that interval avoids the early disconnect. The same client should accept content pieces of any size, since the piece size in these streams might change.